**Making a scheduled task react to pull requests from the CLI**

An existing Claude Code cloud scheduled task, such as a nightly review, can be set to run on repository events from a CLI session. Start at https://github.com/apps/claude and install the Claude GitHub App on the repository. With Claude Code v2.1.225 or later, ask Claude to attach the trigger, and expect a link to the affected task in its reply. The request for this research preview feature goes through the `/schedule` command:

```text
/schedule add a GitHub trigger to my nightly review for pull requests opened in acme/webapp
```